# Worked example: reading one group's trail in the Claude Compliance API

Suppose the Claude Compliance API's activity feed (`GET /v1/compliance/activities`) returns six activities around one RBAC (role-based access control) group. The values are illustrative.

| Order | `type` | Notable fields |
|---|---|---|
| 1 | `group_created` | `group_id`, `group_name` = "Design" |
| 2 | `group_list_viewed` | no `group_id` |
| 3 | `group_member_list_viewed` | same `group_id` |
| 4 | `group_project_shares_revoked` | `revoked_count` = 2 |
| 5 | `group_skill_shares_revoked` | `revoked_count` = 5, three `skill_ids` |
| 6 | `group_deleted` | same `group_id` |

Event 1 supplies the pairing of ID and name. An RBAC admin or SCIM provisioning could have created the group.

Event 2 shows an admin viewing the list of RBAC groups. With no `group_id`, it cannot be tied to Design in particular. Event 3 can, since it records an admin viewing the members of the group that it names.

Event 4 says that the group's project shares in one organization were revoked in bulk, and that two distinct projects lost their share with the group. The optional `claude_project_ids` array gives those projects' tagged IDs when it is present.

Event 5 looks inconsistent at first, with a count of five against three skills. The count covers distinct skills and plugins together, equal to the size of `skill_ids` plus the size of `plugin_ids`, so the remaining two revoked shares are plugins.

Event 6 records the deletion, which again could come from an RBAC admin or SCIM provisioning. It has no `group_name` field, so the name "Design" is recovered by matching its `group_id` to event 1.